The logs of a manufacturing company's automation service are full of bare identifiers such as `btgt_…` and `apc_…`. An on-call developer wants a helper that labels each one, so that she can tell what a failed call was touching.

These IDs come from the Claude Tag API, the beta API for managing Claude Tag in Slack, available to Claude Enterprise organizations only. Each ID that it issues starts with a prefix showing its kind:

| Prefix | Kind | Path placeholder |
| --- | --- | --- |
| `slch_` | Channel | |
| `slws_` | Slack workspace | |
| `capp_` | Claude Tag Bundle | `{bundle_id}` |
| `btgt_` | Bundle target | `{target_id}` |
| `apc_` | Bundle credential | `{credential_id}` |
| `apr_` | Domain entry | `{domain_id}` |

Each value appears as `id` on its resource. The `slch_` and `slws_` values also appear as `slack_channel_id` and `slack_workspace_id` in request bodies and responses. Her helper needs care with `apc_` and `apr_`, which differ by one letter.